Thinking block clearing (`clear_thinking_20251015`), a beta context editing strategy on the Claude API, manages `thinking` blocks from earlier assistant turns. Turns and blocks do not map one to one. A single assistant conversation turn might include multiple content blocks, as can happen when tools are used. It might also include multiple thinking blocks, as can happen with interleaved thinking. A developer planning how much thinking to preserve should allow for both cases.